The claims-intake channel at a pet-insurance comparison site survived its exit from Terraform, but something attached to it went missing. The developer had protected the channel with a `removed` block and then deleted a neighboring block that looked like leftover wiring.

That neighbor was an `anthropic_beta_claude_tag_bundle_target`. In Anthropic's Terraform provider for the Claude Tag API, which manages Claude's Slack settings and is in beta for Claude Enterprise organizations only, this resource attaches a Claude Tag Bundle. Destroying it detaches the Bundle.

The channel's own `removed` block doesn't cover its attachments. Each attachment that should stay needs its resource block replaced by a separate `removed` block with `destroy = false`:

```hcl
removed {
  from = anthropic_beta_claude_tag_bundle_target.claims

  lifecycle {
    destroy = false
  }
}
```

With one such block for the channel and one per attachment, `terraform apply` ends Terraform's management and keeps them all.